# How to rank the items that take up context (TypeScript Agent SDK)

This procedure lists the MCP tools, memory files, custom subagents and skills in a session by token count. It needs TypeScript Agent SDK v0.3.232 or later, where the `SDKContextUsage` type is exported.

1. **Get the report.** Take `context_usage` from the `SDKAssistantMessage` that delivers a `/context` result.
2. **Pick the per-item arrays.** The object also has session-wide fields (`model`, `total_tokens`, `raw_max_tokens`, `percentage`, optional `over_limit`) and a `categories` array with one entry per breakdown row. For individual items, use `mcp_tools`, `memory_files`, `agents` and `skills`.
3. **Merge and sort them.**

```typescript
import type { SDKContextUsage } from "@anthropic-ai/claude-agent-sdk";

function rank(u: SDKContextUsage) {
  return [
    ...u.mcp_tools.map((t) => ({ label: `${t.server_name}: ${t.name}`, tokens: t.tokens })),
    ...u.memory_files.map((m) => ({ label: `${m.type}: ${m.path}`, tokens: m.tokens })),
    ...u.agents.map((a) => ({ label: `${a.source}: ${a.agent_type}`, tokens: a.tokens })),
    ...(u.skills ?? []).map((s) => ({
      label: `${s.plugin_name ?? s.source}: ${s.name}`,
      tokens: s.tokens,
    })),
  ].sort((a, b) => b.tokens - a.tokens);
}
```

4. **Read the labels.** An MCP tool's `name` is its wire name, for example `mcp__linear__create_issue`. On a memory file, `type` is a source label like `Project` or `User`. On an agent, `source` is an identifier like `projectSettings`, `userSettings` or `plugin`.
5. **Allow for gaps.** The `?? []` matters because `skills` is missing when no skills contribute tokens, and `plugin_name` is set for plugin skills. Built-in subagents never show up in `agents`, which covers custom definitions only.
6. **Caption the output.** If you print `model` above the list, describe it as the main loop's model, since it does not refer to a subagent's.